**Q: A colleague told me that adding an advisor model means Anthropic keeps the advice on its servers, which would rule out zero data retention. True?**

Your colleague is mistaken about the feature itself. Claude's advisor tool (beta), which lets an executor model consult a stronger model mid-generation, is eligible for zero data retention. The advisor's output comes back in the API response, and nothing is stored server-side after the response.

The restriction comes from the choice of model. Covered Models such as Claude Opus 5.6 require 30-day data retention, and they still require it when they serve as the advisor. The exception is an organization that qualifies to use those models with zero data retention. An organization or workspace that doesn't meet the requirement sees the request fail.